**I assume I have to open a ticket with Claude Support to get the ACS URL and Entity ID for our Ping connection. How long does that take?**

No ticket is needed, because Support isn't where those values come from. The ACS URL, the Entity ID, and the SCIM credentials for connecting Ping Identity (PingOne or PingFederate) to Claude are all provided in the WorkOS setup flow. That is the single sign-on setup flow inside Claude's Identity and access settings. Start it at claude.ai/admin-settings/identity for Team and Enterprise plans, or at platform.claude.com/settings/identity for Console organizations. The SCIM credentials matter only on Enterprise plans and eligible Console organizations, since SCIM provisioning is limited to those.